A scheduling assistant that Oren built for a music school has two shortcomings. It cannot look at the school's live room calendar, and he wants it to work carefully through tangled clashes between teachers, rooms and students.

These call for different features of the Claude Platform. Tool use gives Claude reach: Oren hands it tools, such as one for the calendar, so that it can act on real systems. Extended thinking lets Claude reason through hard problems, which suits the tangled clashes.

Two boundaries shape his design as well. The context window bounds what Claude can see, while tools and permissions decide what it can do. When the assistant misses information, Oren looks at what is in the window; when it cannot take an action, he looks at tools and permissions. The Claude Academy course Claude Platform 101 covers all four ideas.